**Decision guide: Claude Code in the terminal or in the desktop app?**

Claude Code, Anthropic's coding assistant, can be reached through the `claude` command in a terminal or through the Claude desktop app. These questions help you pick between the two.

**Do you want to avoid the terminal?**
Use the Claude desktop app. It includes Claude Code in its Code tab, and no terminal is needed.

**Which plan are you on?**
The Code tab route is tied to your plan. The desktop app includes Claude Code on five plans: Pro, Max, Ultra, Team and Enterprise. Confirm that yours is among them before choosing this option.

**Are you comfortable in the command line?**
Then install Claude Code there. The work amounts to two steps. First follow Step 1 of the Claude Code quickstart to install it, and then type `claude` in the terminal to start it and log in.

**Will it run on your operating system?**
Claude Code works on macOS, Windows and Linux. On Windows you may run it natively or inside WSL (Windows Subsystem for Linux). A team with a mix of Mac, Windows and Linux machines can therefore all use it.

**Are you following instructions built around the `claude` command?**
Install the terminal version so that you can follow along. The later lessons of Claude Academy's Building with the Claude API course, for instance, use that command.